A graduate student wants to make a first contribution to an unfamiliar codebase and would like some orientation before changing anything. The project is pyvar, hosted at github.com/fibtecltd/pyvar.

The Pyvar Arch Compute plugin in the Claude marketplace is written for this reader. It contains a single item, a skill named `pyvar-arch-compute`, which its listing describes as "Architecture notes for contributors to the pyvar codebase". The intended audience is therefore people who work on pyvar's own code, and the subject is how that code is put together.

To get the notes, the student opens the Pyvar Arch Compute listing and chooses "Add to Claude". Because `pyvar-arch-compute` is the only thing shown under "What's included", there is nothing else in the plugin to choose between.